The job-post-builder skill in Anthropic's Small Business plugin sums up how to work from a user's existing document in two sentences: "The user's format is the source of truth. The reference file is a checklist, not an override." The reference file is the skill's own guide for a phase, such as the job post or the offer letter. Claude consults it to spot missing parts, while the user's document decides the shape.